One error check is not enough when Go code collects a streamed Claude reply into an `anthropic.Message`. A check inside the loop covers each event as it is added to the message, and a check after the loop covers the stream itself.

```go
message := anthropic.Message{}
for stream.Next() {
    err := message.Accumulate(stream.Current())
    if err != nil {
        log.Fatal(err)
    }
}
if err := stream.Err(); err != nil {
    log.Fatal(err)
}
```

In the Claude API Go SDK, the inner check reads the error from `message.Accumulate`, and the outer one reads `stream.Err()`.